**Q: Is the Claude Code extension for VS Code anything more than a chat box? What can I actually do with it?**

Chat is one of five main areas:

- **Chatting with Claude:** point it at files, switch models, and work with its responses.
- **Controlling and reviewing edits:** approve each edit, review a plan before Claude starts, or undo changes.
- **Managing sessions and background tasks:** run conversations side by side and resume past ones.
- **Connecting other tools:** add MCP servers, which link Claude to external tools, add plugins, or let Claude use Chrome.
- **Signing in and checking usage:** switch accounts, use a provider, and see your usage.

From the chat panel, Claude can read, create, and edit files in your project and run commands.